Noor knows that her nightly link checker needs access to another site, but she can't find where to change that. The checker is a Claude Code cloud scheduled task (research preview), and its network access lives in the cloud environment that it uses. For one of her own environments, the path is:

1. Go to claude.ai/code/routines, click the task, open the menu next to its name, and select **Edit**.
2. Find **Cloud environment** below **Trigger**, or under **Advanced settings > General** if it isn't there.
3. Click the cloud icon showing the environment's name, such as **Default**.
4. Hover over the environment in the list and click the settings icon on the right.

An organization-shared environment opens read-only here, so an Owner changes its network access from the **Cloud environments** page in admin settings. These steps don't apply to organizations with the unified HIPAA configuration applied.